An attacker who can send traffic through a proxy that you share with others may be able to reach your organization from an allowed address. With a leaked key or a stolen sign-in in hand, that attacker could potentially use the credential through the proxy. The exposure arises when the shared proxy's address has been added to the IP allowlist, the beta control that limits covered requests to a Claude Platform or Claude Enterprise organization to trusted IP ranges.